`task.cancel` is the way to stop a Python `EnvironmentWorker`, the SDK worker for self-hosted Claude Managed Agents environments, where `task` wraps `worker.run()`. Cancel the task instead of killing the process: the worker then stops its in-flight work item and uploads changed memory files before exiting. Register the cancellation for SIGINT and SIGTERM, and suppress the resulting `asyncio.CancelledError`.

```python
task = asyncio.create_task(worker.run())
loop = asyncio.get_running_loop()
for signum in (signal.SIGINT, signal.SIGTERM):
    loop.add_signal_handler(signum, task.cancel)
with contextlib.suppress(asyncio.CancelledError):
    await task
```